**`httpx2.Request` in a Python `auth` function**

`httpx2.Request` is what an `auth` function receives and returns in the Anthropic Python SDK 2.0.0 (Claude API version `2026-10-21`). The function sees every request, retries included, so it can put the key back in `X-Api-Key` for a proxy that reads that header:

```python
import httpx2
from anthropic import Anthropic, DefaultHttpxClient


def send_x_api_key(request: httpx2.Request) -> httpx2.Request:
    if request.headers.get("Authorization") == f"Bearer {api_key}":
        del request.headers["Authorization"]
        request.headers["X-Api-Key"] = api_key
    return request


client = Anthropic(api_key=api_key, http_client=DefaultHttpxClient(auth=send_x_api_key))
```

For `AsyncAnthropic`, pass `http_client=DefaultAsyncHttpxClient(auth=send_x_api_key)`.